"Where is the folder called contracts?" a provider network analyst asks. He has been testing the part of Anthropic's Claude for Healthcare plugin that answers questions across contract documents, `skills/contracts`, and he expected its saved data to carry the same name.

He is searching for the wrong name. The plugin's conventions file, `plugins/healthcare/CLAUDE.md` in the anthropics/healthcare repository, gives the local data path as `~/.claude/data/healthcare/<component-name>/`, and it says that the component is the server's name, not the skill's. The skill is the task package, and the server is the bundled MCP server that goes with it. The two names can differ, and the file's own example is his case: the contracts skill's server writes to `documents/`.

With the default parent directory, the folder he wants is:

```
~/.claude/data/healthcare/documents/
```